A developer at a bike-share company stores one identifier per row for each place where a Claude setup is connected to Slack. Later she tries to look a connection up and finds that her single value isn't enough, and the stored record doesn't say which setup it belongs to.

In the Claude Tag API (beta, Claude Enterprise organizations only), the setup is a Bundle and the connection to a Slack channel or workspace is a Bundle target. A target doesn't hold its Bundle's ID, and requests for the target need both IDs. Her table should keep the two side by side. In the Python SDK, the target ID comes first and `bundle_id` follows:

```python
client = anthropic.Anthropic()

target = client.beta.organization.claude_tag.bundles.targets.retrieve(
    "btgt_011CZkZpBv9yQd6wKhAr8MnU1CZkZwPd5fSj8tMxUr3ZcH",
    bundle_id="capp_011CZkZjLP1cWxj5EtMmdgbq",
)

print(target.type)
```